Calling the Messages API is one option, and sending batches from a workspace that keeps Anthropic Human Review on is the other. Certain Claude Platform organizations need one of these workarounds, because the Batch API is closed to them in workspaces where that review of safety findings by Anthropic's team is off, including workspaces already migrated to Enterprise Frontier Safeguards. The organizations affected are those with a Legacy Zero Data Retention (ZDR) arrangement.